Prefilling, or writing the start of the `Assistant` turn, can be paired with a format template. The `User` turn gives Claude a full XML template: a `<report>` containing `<summary>`, `<top_products>`, `<regional_performance>` and `<action_items>`, filled with placeholder values. The `Assistant` turn then begins with the opening of that template:

```xml
<report>
    <summary>
        <metric name=
```

This pairing is not available on Claude 4.6 and later models or Claude Mythos Preview, since they do not support prefilling.